Field order on Claude Haiku 4.5 follows the listing in the JSON schema, as it does on all Claude 5.5 and earlier models and on Claude Mythos Preview. A developer on these models should therefore not rely on the order of properties given for later models, or on the later-model account of compiling schemas, apart from its 429 error, which any model can involve. Those two later-model topics are Property ordering and Schema compilation in the Claude API's Structured outputs schema rules.